`metadata` is an optional body parameter, a map or null, of the beta Update a Memory Store endpoint for Claude Managed Agents on Amazon Bedrock. It lists changes to apply to the metadata of a memory store (a named container for agent memories) and does not replace the whole map. A key set to a string is added or replaced, a key set to `null` is removed, and keys left out keep their values. This body adds or replaces `team` and removes `stage`:

```json
{"metadata": {"team": "support", "stage": null}}
```